**Worked Example: Extracting Chart Data with Claude Opus 5.6**

Suppose a team runs a tool on the Claude Platform that sends charts to Claude Opus 5.5 and asks for the values back as structured outputs, meaning responses shaped to a schema that the team defines. The tool also shows thinking summaries on screen as they stream in. The team is considering a move to Claude Opus 5.6.

**Step 1: The reason to move.** Anthropic says Opus 5.6 is better at understanding charts, diagrams, and 3D designs, and reading charts is this tool's job.

**Step 2: The model ID.** The team selects the new model with this identifier:

```
claude-opus-5-6
```

The corresponding ID for Claude Sonnet 5.6 is `claude-sonnet-5-6`.

**Step 3: Token prices.** The 5.6 models have the same input and output token prices as the 5.5 models, so those two rates carry over.

**Step 4: Schema handling.** With Opus 5.6, a structured output is no longer guaranteed to match its schema. The team adds its own check on each response before storing the values.

**Step 5: The live display.** Thinking summaries no longer stream with Opus 5.6, so the team reworks the panel that showed them in real time. Choosing Sonnet 5.6 would not avoid steps 4 and 5, since both changes apply to it as well.

**Step 6: Other places to run the model.** Beyond the Claude Platform, Opus 5.6 and Sonnet 5.6 are both available on AWS, Google Cloud, and Microsoft Foundry.